**Q: Can someone paste a curl command for listing my org's project tag keys?**

This request calls the List Project Tag Keys endpoint of the Claude Admin API:

```bash
curl https://api.anthropic.com/v1/organizations/apps/project_tag_keys \
    -H 'anthropic-version: 2026-10-21' \
    -H 'anthropic-beta: ce-project-tags-2026-10-09' \
    -H "Authorization: Bearer $ANTHROPIC_API_KEY"
```

Set `ANTHROPIC_API_KEY` to an organization-level Admin API key with the `read:project_tags` scope. Keep the `anthropic-beta` header, because a request without it returns `404`. The Admin API for project tags is in beta for eligible Claude Enterprise organizations, and an organization without access also gets `404`. With no query parameters, the call returns up to 20 tag keys, newest first, and excludes archived ones.